# Upgrade Ledger: What Moves and What Stays from Claude Fable 5 to Fable 5.2

Claude Fable 5 is a legacy model, and teams on it should consider Claude Fable 5.2, the current Fable model. This ledger sorts the listed specifications by whether they change.

## What moves

- **Base price.** Input drops from $10 to $8 per million tokens, and output drops from $50 to $40.
- **Prompt cache reads.** Fable 5 pays the usual 10% of base input. Fable 5.2 pays 2.5%, a rate it shares with Claude Mythos 5.2, Fable 5.1 and Mythos 5.1. A third rate, 5%, covers Claude Opus 5.6, Opus 5.5, Sonnet 5.6 and Sonnet 5.5.
- **Reliable knowledge cutoff.** It advances from January 2026 to June 2026.

## What stays

- **Context window.** Both models hold 1M tokens.
- **Thinking.** Adaptive thinking is always on in both: the model chooses how much to think, steered by the effort parameter. Manual `budget_tokens` control, called extended thinking, belongs to earlier Claude models.
- **Default effort.** Both start at `high` on the Claude API. A move to Claude Opus 5.6, Sonnet 5.6 or Haiku 5.5 would shift the default to `medium`. Models without a listed default lack the effort parameter.
- **Max output.** Both stop at 128K tokens on the synchronous Messages API.

## What the upgrade does not add

Outputs of up to 300k tokens exist on the Message Batches API behind the `output-300k-2026-03-24` beta header. The supported models are Claude Opus 5.5, Opus 5, Opus 4.8, Opus 4.7, Opus 4.6, Sonnet 5.5, Sonnet 5, Sonnet 4.6 and Haiku 5.5. Neither Fable 5 nor Fable 5.2 appears among them.